**My repo has a symlink that points to a folder elsewhere on my machine. If Claude Code is in `acceptEdits` mode, will it write through that link without asking, since the link itself sits in my project?**

It won't be auto-approved. In `acceptEdits`, the permission mode that lets Claude edit files without prompting, every path passes through a symlink check. What counts is where the write resolves, not where the link lives. When the resolved location falls outside your working directory and `additionalDirectories`, the write is out of scope and doesn't receive automatic approval, just like a path that names an outside location directly.